Kwame runs deployment scripts through Claude Code on a throwaway test machine. Inside the sandbox, the scripts cannot see his `~/.ssh` keys or `~/.aws` credentials, and he keeps copying files into the project folder to get around it.

Claude Code hides common credential locations from sandboxed commands by default. The setting `sandbox.credentials.preset`, available in Claude Code v2.1.341 or later, turns that off when its value is `"none"`. He can put this in `~/.claude/settings.json`:

```json
{
  "sandbox": {
    "credentials": {
      "preset": "none"
    }
  }
}
```

The change is broad. All of those common locations become readable to sandboxed commands, including the files that hold Claude Code's own sign-in tokens. It may also have no effect: when the `filesystem.allowManagedReadPathsOnly` setting is on, Claude Code accepts `"none"` only from managed settings, the ones his organization deploys.